**Q: I put a `"*"` allow in the tool policy for our GitHub connector in Claude Desktop on 3P, thinking that waves everything through. Merging a pull request still isn't covered. Is that a bug?**

It is intended. For the GitHub entry in `managedMcpServers`, a `"*"` or other wildcard `allow` in `toolPolicy` leaves out seven tools:

- `merge_pull_request`
- `push_files`
- `create_or_update_file`
- `delete_file`
- `actions_run_trigger`
- `pull_request_review_write`
- `delete_repository`

To allow one of these, write an `allow` that names the tool explicitly. Where the rule comes from also counts: an `allow` by name covers the tool when it is set by MDM (mobile device management), by a server that MDM names, or by the Admin Console. For your case, add an `allow` for `merge_pull_request` by name through one of those channels.